**Message templates for customers who hit `user_profile_already_linked`**

These templates suit an app using linked billing in Claude Platform OAuth (beta), where a connection ties a customer's Claude organization to one of the app's user profiles. Choose by the start of `error_description`.

**`This organization already has an active connection`**

The customer may write first, because `auth.claude.com` has already asked them to contact you with the error code. Before replying, check platform.claude.com/customers/user-profiles for another profile of theirs marked **Linked**.

*If you find one:*

> Another profile we hold for you is already linked to a Claude organization. Can you confirm that the organization is yours?

Once they confirm, either bill through that profile, or unlink it and send them to approve again with the profile that was refused.

*If you find none:* the person might have picked an organization belonging to another of your customers.

> Please approve again, and check which organization you select before confirming.

**`This user profile already has an active connection`**

The profile you sent is tied to a different organization. Unlinking it stops billing this customer, and the person might simply be signed in to an account that can't approve for the linked organization, so ask before changing anything.

> Your profile is already linked to another Claude organization. Do you want to stay with it or move to a different one?

*Reply "stay":* keep the connection. If an approval is still needed, someone with the Admin or Billing role in the linked organization gives it, using the same profile.

*Reply "move":* follow the procedure for moving a customer to another organization.